A research lab's systems administrator, Fatima, deploys most software to her cluster as ready-made packages instead of writing each configuration file by hand. She asks whether a Claude plugin can deal with adding, updating and removing those packages.

The packages she uses are Helm charts, and the Kubernetes MCP Server in the Claude plugin marketplace includes three tools for them:

```
install_helm_chart
upgrade_helm_chart
uninstall_helm_chart
```

As their names show, the three cover installing, upgrading and uninstalling a chart. They sit in the same tool list as the server's kubectl tools, such as `kubectl_get` and `kubectl_apply`.

On the setup side, the Kubernetes MCP Server lists Helm v3, installed and in the PATH, as an optional prerequisite. Its required items are kubectl in the PATH, a valid kubeconfig file with contexts configured, and access to a cluster configured for kubectl.